Six questions lie behind the assertions attached to a SOX control. Were all transactions recorded (Completeness)? Did they actually occur (Existence/Occurrence)? Are the amounts correctly recorded (Accuracy)? Are assets and liabilities properly valued (Valuation)? Does the entity hold rights to its assets and obligations for its liabilities (Obligations/Rights)? Is everything properly classified and disclosed (Presentation/Disclosure)? The initials spell CEAVOP, the mnemonic used in the sox-testing skill of Anthropic's Finance & Accounting plugin.